An analyst at a regional health plan has a folder of provider agreements and needs to know which ones let the buyer walk away without cause, and on how much notice. Reading each one by hand would take a week. The Contract Reasoning skill (`skills/contracts`) in Anthropic's Claude for Healthcare plugin, found in the GitHub repository anthropics/healthcare, is built for this: it answers plain-English questions across a corpus of contract documents with verified citations, and its listed audiences are payers and providers. She could ask, "which of these contracts let the buyer terminate for convenience, and on what notice?" One limit applies. The whole plugin is experimental and provided as-is for evaluation against test/sandbox systems. It is not validated for clinical use, and it should not drive patient-care or coverage decisions without qualified human review.